`commonroom_list_objects` is the tool that the Common Room plugin's prospect skill has Claude use to split known records from new ones in List Mode, the procedure for qualifying a list that a seller brings. Each row is checked with it, contacts by email and organizations by domain. A record that turns out to be known, meaning it is already in Common Room, keeps its scores, owner, segments and signals.